**If I add Anthropic's "investigate first" prompt, is Claude banned from saying anything about code until it opens files?**

Not entirely, because the prompt has an exception for certainty. The sample, which is wrapped in `<investigate_before_answering>` tags, closes with this sentence:

```text
Never make any claims about code
before investigating unless you are certain of the correct answer - give grounded and
hallucination-free answers.
```

So Claude may state something without investigating when it is certain of the correct answer. The rest of the sample still forbids speculating about unopened code and requires reading any file that the user references. Current Claude models, including Claude 4.6 and later models and Claude Haiku 4.5, are already less prone to hallucination and base their answers on the code. The prompt reinforces that behavior further in agentic coding.